# Reading a script line by line: a house-style editing agent

The Python SDK script below builds an editing agent in Claude Managed Agents (beta, header `managed-agents-2026-04-01`). Its expertise comes from a custom skill, a directory you author with a `SKILL.md` file inside.

```python
import anthropic
from anthropic.lib import files_from_dir

client = anthropic.Anthropic()

skill = client.skills.create(
    files=files_from_dir("house_style"),
)
print(f"Latest version: {skill.latest_version_id}")

agent = client.beta.agents.create(
    name="Style Editor",
    model="claude-opus-5-6",
    system="You edit documents to match the house style.",
    skills=[
        {"type": "anthropic", "skill_id": "docx"},
        {"type": "custom", "skill_id": skill.id, "version": "latest"},
    ],
)
```

**The second import.** `files_from_dir` lives in `anthropic.lib`. Given the local directory `house_style`, it supplies the value for `files`.

**The first call.** `client.skills.create` uploads the skill to the workspace. The returned object exposes the new `skill_*` ID as `skill.id` and the newest version as `skill.latest_version_id`.

**The argument that is absent.** No `display_name` is passed, so the display name is taken from the `name` field in `SKILL.md`. An explicit value may run to 255 characters and may match another skill's display name in the same workspace.

**The second call.** Agent creation sits under `client.beta.agents`, while skill creation sits under `client.skills`. The call takes `name`, `model`, `system`, and `skills`, and the list can combine `anthropic` and `custom` entries, as it does here.

**The order.** Creation comes first because the agent's custom entry needs the ID that the upload returns. The `docx` entry needed no earlier step, as it is pre-built.

This script does not describe Amazon Bedrock, where agents get skills from folders without the Skills API.